**Our security team is in the Cyber Verification Program. Since EFS can be combined with it, those requests fall under our data retention exemption too, right?**

They don't, if the exemption came from the Enterprise Frontier Safeguards (EFS) application. Two separate rules are at work. EFS itself, which is in beta, can be combined with the Cyber Verification Program. The data retention exemption is a different thing: it lets an organization that already has Legacy zero data retention (Legacy ZDR) use supported Covered Models, the models that require data retention, under Legacy ZDR. An exemption obtained through the EFS application leaves out Cyber Verification Program requests, so don't plan on it applying to that traffic.